The SQL has run, and a wedding-venue group's revenue assistant now holds its rows. What remains is getting them back to the script that Claude Opus 5.6 wrote, which is paused on a `tool_use` block with `"id": "toolu_def456"`.

In programmatic tool calling on the Claude API, where Claude's code calls tools from a code execution container, the client answers with a user message like this one for the Python SDK:

```python
{
    "role": "user",
    "content": [
        {
            "type": "tool_result",
            "tool_use_id": "toolu_def456",
            "content": '[{"customer_id": "C1", "revenue": 45000}, ...]',
        }
    ],
}
```

`tool_use_id` repeats the `id` of the programmatic `tool_use` block. The result travels as a string, here JSON, which the running code can parse with `json.loads`. Only `tool_result` blocks are allowed in this message. The request also needs the full history, the paused response's `container` ID and the original `tools` array, including the code execution tool (`code_execution_20260120` or later).